**Printing the output of a plugin skill from TypeScript**

Suppose a TypeScript program must run the `greet` skill from a plugin in `./my-plugin` and print what Claude answers. Three pieces are needed: the plugin's path so that it loads, the prompt `/my-plugin:greet` so that the skill runs, and a loop that keeps only assistant messages and logs their `message.message.content`. All three come together in one call to `query()` from the Claude Agent SDK package `@anthropic-ai/claude-agent-sdk`.

```typescript
import { query } from "@anthropic-ai/claude-agent-sdk";

const messages = query({
  prompt: "/my-plugin:greet",
  options: { plugins: [{ type: "local", path: "./my-plugin" }] }
});

for await (const message of messages) {
  if (message.type === "assistant") console.log(message.message.content);
}
```